**Q: I want my Go admin tool to log a person out. Is calling `Remove` on the user the only option?**

No, the Anthropic Go SDK has a dedicated method for signing out an organization user: `client.Beta.Organization.Users.SignOut`, part of the beta API surface. You pass a context, the user ID and an `anthropic.BetaOrganizationUserSignOutParams` value. The SDK sends POST /v1/organizations/users/{user_id}/sign_out and returns `(*anthropic.BetaOrganizationUser, error)`. `Remove` is a separate operation that calls DELETE /v1/organizations/users/{user_id}. The signatures differ too, since `SignOut` takes the params struct as its third argument and `Remove` has none.

```go
// body is an anthropic.BetaOrganizationUserSignOutParams value
user, err := client.Beta.Organization.Users.SignOut(ctx, userID, body)
```